Which control you need decides how to drive a custom-tool agent on the Claude Messages API. Catching a tool error, or altering a result (adding `cache_control` for prompt caching, for instance), is covered by the SDK's beta tool runner, which automates the loop. Having a person approve calls, logging in a custom way, or executing tools only under certain conditions points elsewhere. For those needs, the recommendation is a manual agentic loop.